Perhaps another of your organizations linked an AWS account, Google Cloud project or Azure subscription before you did, so check that possibility first. An account can't be linked in two places, so retrying in the Verification Portal for Claude Platform won't help. Relocating it means contacting Anthropic support or your account team. The message that signals this conflict is “This account is already linked somewhere else”.